**Where the choices go in an untitled multi-select enum**

The selectable values of an untitled multi-select enum in the Model Context Protocol (MCP) sit one level down, in a nested object with exactly two properties:

```json
{ "type": "string", "enum": ["Red", "Green", "Blue"] }
```

An empty `enum` array fails, since at least one string is needed. Omitting `type` or giving it a value other than `"string"` fails too, as does adding a third property. That nested object is the `items` property of `UntitledMultiSelectEnumSchema`, as defined in the meta-schema proposed by SEP-1330 (created 2025-08-11), a historical record that defers to the current specification.